A data analyst at a credit union spends most of his week reading every free-text survey answer and checking the automatic labels attached to it. He has little time left for interpreting results, and he wonders whether reviewing everything is a permanent requirement.

Pacific Community Ventures (PCV), a community lender, went through that transition with AIKKA, its voice survey tool, which runs on Claude Opus through the API and has Claude tag transcribed answers for sentiment, emotion and theme. According to Anthropic's case study, PCV's data scientist still reviewed nearly everything by hand in AIKKA's early days. Over the year before the case study, the team's confidence in Claude's tagging grew enough that it switched to spot checks. Human review did not disappear; it shrank from every response to spot checks, and the time recovered went into the analysis itself.